**Legacy ZDR and attaching a CMEK key**

Legacy zero data retention (Legacy ZDR) adds two actions when a Claude Platform organization attaches a customer-managed encryption key (CMEK) to a workspace. After selecting the workspace on the Claude Console's Data retention page, choose **Standard data retention**, which makes the **Encryption key** setting appear. Then, once you have picked the key and clicked **Save**, click **Accept** on the data retention terms.